The `.env` file of the Linux transcription bot in the partner-built Zoom plugin (GitHub repository anthropics/knowledge-work-plugins) holds the bot's settings as environment variables, in four groups: Zoom SDK credentials, meeting information, the transcription service key and the bot's own configuration.

```bash
# Zoom SDK Credentials
ZOOM_CLIENT_ID=your_client_id
ZOOM_CLIENT_SECRET=your_client_secret

# Meeting Info
ZOOM_MEETING_NUMBER=1234567890
ZOOM_MEETING_PASSWORD=abc123

# Transcription Service
ASSEMBLYAI_API_KEY=your_api_key

# Bot Config
BOT_NAME="Transcription Bot"
BOT_JOIN_RETRY_ATTEMPTS=5
BOT_JOIN_RETRY_INTERVAL_MS=60000
```

The credential, meeting and API key values shown are example placeholders.